`filter[]` on `GET /v1/organizations/analytics/artifacts`, the Claude API's beta Get Artifact Activity endpoint, supports five dimensions: `artifact_type`, `is_shared`, `product`, `rbac_group_id` and `user_id`. A dimension is the part before the colon in a `dimension:value` filter string. Naming any dimension that the endpoint does not support makes the request return a 400 error.

```text
filter[]=is_shared:false
filter[]=product:cowork
```